**A 120s git timeout for the plugin marketplace**

The default git timeout for Claude Code's plugin marketplace went up to 120s, from an earlier 30s, in version 2.1.51. In that version, installing plugins from npm sources also gained two abilities: using a custom npm registry and pinning a specific version. Users who need a git timeout other than the default can configure it with `CLAUDE_CODE_PLUGIN_GIT_TIMEOUT_MS`.